According to its marketplace listing, the GitLab plugin for Claude Code has five key capabilities. It can browse and manage Git repositories, and it can create and review merge requests. It also shows pipeline status and job logs, manages project issues and milestones, and works with project wikis. Together these bring a GitLab project's code, pipelines, planning and documentation into Claude Code.